Given five minutes at a faculty meeting, a structural biologist finds that his draft deck has twenty crowded slides. Skill 8, Integration and Synthesis, part of the scientific-problem-selection skill in the Bio-Research plugin (anthropics/knowledge-work-plugins), describes a 3-slide, 5-minute presentation he can use instead. Slide 1, The Opportunity, holds the setting, the problem statement, one key figure or schematic, and why it matters. Slide 2, Your Approach, holds the new idea or angle, key experiments or analyses, what makes the work feasible, and decision tree highlights. Slide 3, Impact and Timeline, holds what will be learned or enabled, success metrics, a timeline with milestones, and his advantage. The design tips are to keep text minimal (bullets are fine), use strong visuals, tell a story rather than catalog facts, and let passion show through.